**I've always assumed tool errors in the Anthropic Python SDK are text only. Whatever I raise gets turned into a string for Claude, right?**

That holds for plain Python exceptions, whose `repr()` is sent to the model as a text error. `ToolError`, imported with `from anthropic.lib.tools import ToolError`, works differently. It accepts content blocks, the typed pieces of message content such as `{"type": "text", ...}` and `{"type": "image", ...}`, so a function defined with `@beta_tool` can put images or other structured content in its error response.

Your assumption is still correct in one case. When the `ToolError` comes from a browser toolset or a computer toolset (the SDK's subclassable toolsets for driving a real browser or a desktop), only its text blocks are sent, so an image block included there doesn't reach the model.